# What a Dream Reads and What It Writes

Dreams is a beta feature of the Claude API. A dream is an asynchronous job that draws on past sessions to produce a reorganized version of a memory store. The job begins with a create request:

```
POST /v1/dreams
```

Since the work runs asynchronously, the response is the dream itself, which the caller then polls for the result.

**Inputs.** A source that a dream reads is called an input, and its type is `BetaDreamInput`. An input takes one of two forms: a memory store, described by `BetaDreamMemoryStoreInput`, or a set of sessions, described by `BetaDreamSessionsInput`.

**Model.** The request that creates a dream also determines the model that runs it, and that one model does all of the dream's work. A request may give only a model ID, but the response always reports the model as an object of type `BetaDreamModelConfig`.

**Destination.** The `output_behavior` setting decides which memory store receives the result. Its two options are `create_new` and `update_existing`. A create request that omits the setting gets `create_new`.

**Outputs.** The result of a dream is held in a memory store, and the dream points to that store through its `outputs`. An entry there (`BetaDreamOutput`) is a reference to the memory store holding the result, and `BetaDreamMemoryStoreOutput` describes that store as it appears in `outputs`.